**Organization-wide instructions in Claude for Teachers**

Organization-wide instructions are instructions for Claude that an admin sets for the whole organization. They are available in a Claude for Teachers organization set up by a US K-12 school or district, which is a free Claude Enterprise organization for educators. Admins set them in Organization settings, where they also manage members, assign roles, choose connectors, set a default model, and track usage.